**Q: Total beginner here. Everyone keeps telling me I need a "key" before I can call Claude from my own program. Where do I even get one?**

The thing they mean is an API key, and you create it in Claude Console. Log in to your Claude Console account and create the key there. A valid API key is what you need in order to make requests to the Claude API, so this comes before anything else. Once you have it, a sensible next move is to confirm that your connection works: make a test request to the Claude API with the key, then check whether that request was successful.